Developers who want to know how to structure a project context file for Claude Code, which best practices apply to it, and how to get the most out of the tool have an Anthropic article on those three topics. It is dated November 25, 2025, is filed under the Claude Code product, and carries the title "Using CLAUDE.md files: Customizing Claude Code for your codebase".